A DevOps engineer at a payments company has been handed a ticket: get the client-onboarding screening agent running as a hosted agent by Friday. She has cloned Anthropic's `anthropics/financial-services` repository and wants to know what to set and what to run.

For the KYC Screener managed-agent template, which parses onboarding documents and screens them for sanctions and politically exposed person (PEP) matches, deployment takes two environment variables and one script. From the template's directory, `managed-agent-cookbooks/kyc-screener`, she runs:

```bash
export ANTHROPIC_API_KEY=sk-ant-...
export SCREENING_MCP_URL=...
../../scripts/deploy-managed-agent.sh kyc-screener
```

She replaces the placeholder values with her own. The relative path `../../scripts/` assumes that she is inside the template's directory, two levels below the repository root. The argument `kyc-screener` is the agent's slug. The script uploads the skills, creates the leaf workers, and calls `POST /v1/agents` with the resolved config.